**Is there a cheat sheet for which MCP tunnel versions get upgraded and which have to be thrown out and rebuilt?**

For MCP tunnels in Claude Enterprise, the action follows from what the tunnel runs today:

| What it runs | Action |
| --- | --- |
| Release 3.0.0 or later | Regular upgrade to a new release |
| Release 3.0.0 or later, previously upgraded from alpha | Regular upgrade to a new release |
| A `3.0.0-alpha` release of the Helm chart | Alpha-release upgrade |
| Helm chart 2 or earlier | Replace the tunnel |
| The research preview's Docker Compose file | Replace the tunnel |

The two replacement cases show the banner "This is a beta tunnel" under **Organization settings > Tunnels** and cannot be upgraded in place. Confirm the starting point first, since the wrong steps can cut the tunnel off.